**Q: On our self-hosted runner we call `claude -p` from inside a Claude Code session. In older versions that inner run shared the outer session's ID and transcript. How do I get that back?**

A: Use the environment variable that Claude Code 2.1.317 added for this, and set it to `1` on the self-hosted runner:

```
CLAUDE_CODE_DISABLE_NESTED_SESSION_ID=1
```

With that set, a `claude -p` run inside a session uses that session's ID and transcript, as it did in earlier versions of Claude Code. The 2.1.317 changelog describes the variable for self-hosted runners specifically.